**Q: Cookbook tool eval, sample run: how did the calculator with no descriptions score?**

It scored 7/8, or 87.5% accuracy. That result comes from the sample run of the Claude Cookbook "Tool evaluation" notebook, published September 10, 2025, whose Python code sets the model to `claude-sonnet-4-6`. The `calculator` tool had an empty string for both its `description` and the description of its `expression` parameter. Across the 8 tasks, the average task duration was 22.73s, the average was 7.75 tool calls per task, and the total came to 62 tool calls. The call counts matter alongside accuracy: the agent's summaries described failed attempts with unsupported syntax and functions before it reached its answers.